**Q: We've read up on what unified Claude changes and passed it along internally. What do I actually do to get security moving?**

You've reached "Review security," the second of the four stages in Claude Academy's collection for moving an Enterprise organization to unified Claude, the single experience that joins chat and Cowork. It asks two things of you: send the guide to your organization's reviewer, and agree a decision date.

Sending the guide is only half of the stage, since it also calls for settling when the decision will be made. "Review security" follows "Understand the change" and comes ahead of "Set up and pilot," the stage in which you agree settings and spend and start small.